`/ip-legal:clearance` is the trademark first-pass skill in the ip-legal plugin of Anthropic's claude-for-legal repository. For every similar mark that a search turns up or that the user supplies, it instructs Claude to capture six items. They are the mark itself, in exact characters with any stylization; where it came from, such as a TESS registration number, Madrid designation, state registry, case citation, domain or social handle; the classes and goods-services description from the register; the owner; the status; and the first-use date if one is available.